Reading all project activity for a Claude Enterprise organization can take several requests, because Get Chat Project Usage (`GET /v1/organizations/analytics/apps/chat/projects`, beta, `read:analytics` scope required) returns results page by page. Each 200 response from this Claude API endpoint is a JSON object with an array of project activity rows and an opaque cursor. A client passes the cursor back in the `page` query parameter and stops once the cursor is null, which means no results remain. The array is the `data` field, and the cursor is the `next_page` field.